Counting the built-in tools of Claude Managed Agents (beta) gives eight. One is a shell tool, `bash`. Three handle file contents: `read`, `write` and `edit`. Two do matching and searching: `glob` and `grep`. Two reach the web, `web_fetch` and `web_search`, and those two are missing on Amazon Bedrock. All eight belong to a single toolset, whose type is `agent_toolset_20260401`.